**The limits of fixing a corner case or two**

Users of an application built on the Claude API frequently behave in very unexpected ways that never occurred to the developer. A prompt can therefore remain vulnerable even after some checking and a couple of fixes for unusual cases. That level of effort improves on a single trial, yet it does not account for everything users will do. It corresponds to the second option after drafting a prompt: testing a few times and tweaking for a corner case or two.